**Matching report values to a list of cost codes**

Code that maps report rows to known cost codes may meet a value that belongs to none of them. Eligible Claude Enterprise organizations running the beta Usage and Cost Analytics API report grouped by `tags.claude_apps` should plan for this case, along with everything that holds for a report by project tag. Such a value can be recognized by how it starts: anything beginning with `anthropic:unknown` lies outside the tag's set of values.